A typical post in an internal help channel first needs either a policy answer or a follow-up question, because the requester has often omitted a detail. An IT team that wants this opening reply supplied for each request can have Claude write it from the team's knowledge base. The product for the job is Claude Tag, which puts @Claude in the IT help channel once the knowledge base is connected there.